Lucia, a reviewer on a fintech team, doubts that a second-hand report about code is enough to design from. She asks whether the assistant opens the files itself after its helper agents finish looking around.

In the Feature Development Plugin from Anthropic's `claude-plugins-official` repository, it does. During Phase 2 of the `/feature-dev` workflow, the `code-explorer` agents, which explore the codebase in parallel, return comprehensive analyses with key files to read. Claude then reads all the identified files to build deep understanding, and afterward presents a comprehensive summary of findings. The README's example output includes this list:

```
Key files to understand:
- src/auth/AuthService.ts:45 - Core authentication logic
- src/middleware/authMiddleware.ts:12 - Request authentication
- src/config/security.ts:8 - Security configuration
```

The same example also names similar features found, such as session management in `src/session/`.